`BetaManagedAgentsModel` lives in the package `com.anthropic.models.beta.agents` and names the model of a Claude Managed Agents (beta) agent in the Java SDK. Its `of(...)` method takes a model ID such as `"claude-opus-5-6"`, and the value it returns goes to `.model(...)` on the `AgentCreateParams` builder. The model is thereby set on the agent object.

```java
import com.anthropic.models.beta.agents.AgentCreateParams;
import com.anthropic.models.beta.agents.BetaManagedAgentsModel;

var builder = AgentCreateParams.builder()
    .name("Coding Assistant")
    .model(BetaManagedAgentsModel.of("claude-opus-5-6"));
```